Because Data Subject Access Requests (DSARs) get audited, each one leaves a record with six items: when it was received, when identity was verified, when the response went out, what was produced or deleted, which exemptions were claimed and on what basis, and who handled it. The entry belongs in the team's DSAR tracking tool if there is one, and a log file is enough if there is not. This logging is Step 6 of the dsar-response skill in the privacy-legal plugin of Anthropic's claude-for-legal repository.